Extended thinking's platform coverage spans Anthropic's own API and several cloud services. The feature, a deprecated setting in which `budget_tokens` fixes a thinking budget, can be used on the Claude API, Amazon Bedrock (`bedrock-runtime` included), Claude Platform on AWS, and Microsoft Foundry. It is also offered through Claude Models on Google Cloud, in both the Anthropic managed and the Google managed form.